Pause for a few seconds and read the list again when you can't tell whether an IP allowlist write through the Claude Admin API (beta) went through. An outright refusal leaves the list untouched, and resending a write that was saved has no effect if nothing else has changed the list. Doubt arises after a timeout, after an automatic retry, and after status 503, returned when the list couldn't be read or saved or the save couldn't be confirmed. The read in the Python SDK:

```python
import anthropic

client = anthropic.Anthropic()

allowlist = client.beta.organization.ip_allowlist.retrieve()

print(f"version: {allowlist.ip_ranges_version}")
```